**Continue request: how to deliver a late result in it**

A continue request extends a message thread, the Claude Messages API beta (header `message-threads-2026-08-12`) that briefly stores a conversation on the server. It carries only the new messages plus `"thread": {"type": "continue", "previous_message_id": "<previous response id>"}`. When it delivers a late result, meaning an async tool call's result sent on a later request, that result belongs in the first message, before any text there. Any such request can return a 404 with the code `thread_not_found`, even if the thread was used moments earlier.

```python
# Python SDK: messages for the continue request
new_messages = [
    {"role": "user", "content": [late_result, text_block]},  # result first, text after
]
```